# Worked example: planning for change across three MCP extension stages

A team building a Model Context Protocol (MCP) client lists the extensions it wants and works out how much each may change, based on its stage.

**File handling is Experimental.** The client should send files to a tool and also list and search Resources. `experimental-ext-file-uploads` covers moving files between a client and a tool out of band. `experimental-ext-filesystems` covers operations on Resources beyond a single read, such as listing, search and writes. At this stage anything may change at any time, so the team assumes no part of either design is settled.

**Pre-connection discovery is Beta.** The client should show a server's metadata before connecting. MCP Server Cards, the official extension in `modelcontextprotocol/ext-server-card`, lets clients discover that metadata over HTTP. Its destination, Stable or Core, is not yet stated. Beta extensions should favor additive changes, such as new optional fields or capability flags in the settings object. Breaking changes remain allowed, though they should be rare, batched, announced first in the Working Group or Interest Group, and recorded in a changelog. The team decides to follow the group's announcements and the changelog.

**Machine-to-machine authentication is Stable.** OAuth Client Credentials, in `modelcontextprotocol/ext-auth`, is at the Stable stage. Stable extensions are published as immutable revisions tied to core protocol revisions, for example `specification/stable/<name>/2026-07-28/`. Pending edits collect in `draft/` and apply only with a new core protocol revision. The client and a given server get the behavior defined for the protocol revision they negotiate, so the team reviews this extension when it adopts a new protocol revision.